**A stopped turn with no specific cause named**

Many mid-task failures in Claude Tag have their own wording in Slack, such as the notices about API rate limits or usage credits. An error that fits none of them gets a general message, so the reason differs from case to case. A mention of `@Claude` in that thread retries and resumes from the stopping point, and a failure that recurs on each attempt should be reported as feedback from that thread. The general message reads "Something went wrong and I couldn't finish this turn. Mention me to retry."